**Q: I'm new to evals. How does the claude-cookbooks classification evaluation pick out the part of the model's response that should be checked?**

It uses a transform function. In the classification evaluation in Anthropic's claude-cookbooks repository, the transform is a Python function that extracts the specific output to be tested from the LLM response. The tests are then concerned with that extracted output. The transform is defined in the `defaultTest` section of `promptfooconfig.yaml`, the configuration file that orchestrates the evaluation in Promptfoo, the testing tool the cookbook uses. If you want to know how responses are processed before testing, `defaultTest` is the part of that file to read.